**Q: I'm on Claude Pro and I enjoyed one of my monthly recaps from a while back, but I can't find it on the Reflect page anymore. Is there any way to read it again?**

Try exporting your Claude data. Saved monthly recaps from earlier months are included in the data export, even those that the Reflect page no longer displays. You can run the export on the web or in Claude Desktop. The old recap won't be in there if you deleted it, or if a newer recap for the same months replaced it. It's also normally left out when a chat, session, or task that it drew on was deleted, though such a recap can occasionally stay stored for longer and appear until it's removed.